Reading that JWT is deprecated at Zoom, Elena worries about her company's virtual classroom product. It is built on the Zoom Video SDK and uses JWT token signatures, and she asks her team whether that code must be rewritten.

The deprecation is narrower than she feared. What is deprecated is the JWT app type on Zoom Marketplace, a legacy way of authenticating to the Zoom REST API without user interaction. The authentication-flows guide in the partner-built Zoom plugin, found in Anthropic's knowledge-work-plugins repository, states that this does not affect JWT token signatures used elsewhere and names the Video SDK as an example.

Elena's Video SDK signatures are therefore outside the change. If her company also has a JWT app on Zoom Marketplace, that app is the item to migrate, and its replacement is a Server-to-Server OAuth app.